**The API keys page for Claude Console Workspaces**

The API keys page (platform.claude.com/settings/keys) is where API keys for a Claude Console Workspace are managed. Selecting a Workspace from the Workspace dropdown menu lists only that Workspace's keys. To make a new key, click "Create key", give it a descriptive name, and click "Create key" again. To revoke a key, click the ellipsis next to it, select "Disable API key" or "Delete API key", and confirm. Deleting an API key is permanent and cannot be undone.